**Same migration, two different actor types?**

*In the Compliance API Activity Feed, I expected every memory activity from Anthropic's move off the legacy memory experience to look alike. Why would some name a user and others a system?*

The label changed partway, and older records were left alone. Originally, memory activities from Anthropic's bulk migration off the legacy memory experience carried a `user_actor`, which identified the user who owns the memory. On September 28, 2026, the Activity Feed began recording a `system_actor` on them, with the actor's `service` set to `memory-migration`. Activities that were already recorded did not get relabeled, so those kept their `user_actor`.